SEP-2567, a Final Model Context Protocol (MCP) proposal created on 2026-03-11, takes the session concept out of the protocol and removes the `Mcp-Session-Id` header along with it. In place of state that was implicitly scoped to a session, it uses explicit state handles. A state handle is an identifier that the server mints and that the model then carries and threads through the calls that follow. The SEP records the design as accepted, and the current MCP specification holds the authoritative requirements.